Many law firms keep a playbook, an internal guide to the positions they take in negotiations and the fallbacks they will accept. A junior associate at such a firm gets a clean, convincing limitation of liability clause drafted inside Word and wonders whether it can go straight to the supervising partner.

The clause came from Claude for Word, Anthropic's add-in for Microsoft Word, generally available on Pro, Max, Team, and Enterprise plans. Its best practices tell users to verify that outputs match their firm's playbook and standard positions. The associate should therefore put the drafted clause beside the playbook entry, compare them point by point, and correct or reject whatever departs from the firm's position. The add-in is not recommended as a replacement for legal or financial judgment.